**Questions non-lawyers ask about the product-legal plugin**

These answers reflect the cold-start-interview skill, the setup interview of the product-legal plugin in Anthropic's claude-for-legal repository. They apply to users who identify as non-lawyers, whether or not they have an attorney to consult.

*Are any features locked?*
No. The skill says non-lawyers can use every feature: launch review, feature risk assessment, marketing-claims review and triage.

*Will the plugin say a launch is cleared?*
It frames outputs as research for attorney review, not as verdicts. In place of "cleared to ship," a non-lawyer receives "here's what I found and here are the questions to ask before you ship."

*When does it stop and ask?*
Before steps that carry legal consequences. The skill lists clearing a launch, publishing a marketing claim and approving a claim for external use. At those points the plugin asks whether an attorney has reviewed the matter and assembles a short brief to make the conversation with that attorney fast.

*Is this explanation repeated on every output?*
No. Claude is instructed to say it once and not to repeat it on each output.

*Is it just a disclaimer?*
The skill says it is not. It presents the arrangement as the plugin knowing the difference between its strengths, which are research, organization and structure, and licensed legal judgment about the user's specific situation, which a tool can't provide. It adds that a few hours of a lawyer's time at the right moment usually costs less than the mistake.